**I want the output files from a finished session before I shut down its sandbox. Is grabbing them first risk-free? This is self-hosted Claude Managed Agents.**

It's a trade-off that you settle before stopping anything. If the session has ended, stopping its sandbox can delete the session's files, so copying has to come first if you want them. The cost is that the sandbox's code keeps running for as long as the copy takes, which matters when you suspect that the code is compromised. Weigh the files against that extra running time. There's a second, separate loss to expect on self-hosted Claude Managed Agents: a manual stop discards any memory edits that the worker hasn't uploaded yet.